**Scope of Enterprise connector permissions**

Connector permissions in Claude Enterprise custom roles govern the connectors an organization has added under Organization settings > Connectors, for members whose role is "Custom." Two cases fall outside them. They don't govern connectors a member runs locally on their own machine, and they don't govern Claude Cowork when it's deployed on a third-party platform. For third-party Cowork deployments, use MDM instead.